Farida, a site reliability engineer, wants timings that include real network delay and a direct measure of when output first shows up. She is deciding which of the Claude Cookbooks latency optimization result files to use.

`race.jsonl` fits. It has all the fields of `sweep.jsonl` and two more. `call_first_visible_secs` gives each model call's seconds to its first text or tool call, measured directly. `first_cache_read` gives the first call's cache read.

The clock is different as well. Seconds in `race.jsonl` were timed by the client that ran the loop, from the start of each request to its last event, so the network is included. In `sweep.jsonl` and `baseline.jsonl`, by contrast, seconds rest on the service's own timing with a fixed 0.13 seconds a call standing for the network. Farida should keep that difference in mind before placing seconds from both in one chart.